**`managed-settings.d/` and blocked `.json` writes in Claude Code**

`managed-settings.d/` is Claude Code's managed settings folder. When Claude Code can't work out where that folder leads and `permissions.blockWritesOutsideWorkingDirectories` is on, every `.json` file counts as a settings file, so Claude's writes to any of them are blocked. The error states the rule: "While a managed settings folder cannot be resolved, any .json file counts as one." Ask your administrator to check the folder.